Learning while working is a main reason that Anthropic's StockPilot workshop brings in Claude Code, alongside help with iterating on the inventory agent. To support this, Claude Code is instructed to show its reasoning before it makes a requested change, and then to carry the change out. The workshop calls this approach "explain-then-edit", and the instruction lives in the repo's `.claude/CLAUDE.md` file.